Gemini MCP, the Claude plugin for the Gemini digital-asset exchange, includes a group of tools for public market data. Among them are `gemini_list_prices`, `gemini_list_symbols`, `gemini_get_symbol_details`, `gemini_get_ticker`, `gemini_get_ticker_v1`, `gemini_get_order_book`, `gemini_list_candles`, `gemini_list_derivative_candles` and `gemini_list_market_trades`. All nine appear in the tool list of the plugin's entry in the Claude marketplace on claude.com.